`user_actor` is the actor type that carries `user_id` and `email_address` on a Claude Academy enrollment, one member's record in one course, as listed by the Admin API for Claude Enterprise organizations. Anthropic can add types of actor, so code checks `actor.type` before it reads the actor's other fields. In Anthropic's Python SDK:

```python
client = anthropic.Anthropic()

enrollments = client.organization.academy.enrollments.list(
    order_by="updated_at", order="asc", limit=1000
)
for enrollment in enrollments:
    if enrollment.actor.type == "user_actor":
        print(enrollment.actor.user_id)
```